The Usage and Cost Analytics API (beta), which reports an organization's historical Claude token usage and cost, authenticates differently on two cloud platforms. On Claude Models on Google Cloud (Anthropic managed) and on Claude Platform on AWS, requests use the platform's own credentials. Those credentials take the place of the Admin API key or `read:analytics` key that Claude Console and Claude Enterprise organizations otherwise send.